**The "last cacheable block" rule in Claude automatic caching**

"Last cacheable block" describes what the Claude API caches when `cache_control={"type": "ephemeral"}` is passed at the top level of a request. Of the blocks in that request that can be cached, the final one is selected. The selection happens automatically, so the developer adds no marker to any block. The Python call below leaves the choice to the API.

```python
response = client.messages.create(
    model="claude-opus-5-6",
    max_tokens=16000,
    cache_control={"type": "ephemeral"},  # auto-caches the last cacheable block
    system="You are an expert on this large document...",
    messages=[{"role": "user", "content": "Summarize the key points"}]
)
```